# Questions and answers for engineers bringing a CAD model to design-space-explore

The design-space-explore skill belongs to Anthropic's Claude for Manufacturing plugin and generates design variants from a CAD model. It first runs a parametric check, a test of whether the parameters you name are *driving*, meaning that dependent geometry regenerates when they change.

**Why check a model that is already in production?**

According to the skill's own reference, many real production models are not properly parametric. The reference ranks this as the single biggest practical risk in the skill, says it is worth taking at face value, and rejects the idea that it is an edge case.

**What happens to each parameter I name?**

The skill tells Claude to begin by reading the current value and confirming that the parameter is an actual model parameter, as opposed to a similar-looking dimension typed into a sketch. Claude is then to test whether changing it regenerates the geometry that depends on it.

**Is that test destructive?**

It does not have to be. Where the CAD tool supports it, the test can be a small probe change that is then reverted.

**My part references geometry in another document. Will I hear about it?**

Yes, and before generation starts. The skill tells Claude to give you an explicit warning about such external references and not merely to log a flag. The warning names what is referenced and says that variant generation can break it. You can then decide whether to go ahead knowing the risk, instead of finding a broken assembly reference once the batch has run.